`phone:write:send_fax` is a Zoom Phone granular OAuth scope that covers two endpoints, "Send fax" and "Upload fax file". The scopes reference in the Zoom plugin's `oauth` skill (anthropics/knowledge-work-plugins, `partner-built/zoom-plugin`) lists three forms for both endpoints: one with no level suffix, one ending in `:admin` and one ending in `:master`.

```
phone:write:send_fax
phone:write:send_fax:admin
phone:write:send_fax:master
```